A product manager at a logistics firm has four items on next quarter's list: a customer-facing web app, an interface that partner systems can call, some automated routines, and a feature that uses AI. Browsing the Claude marketplace, he wants to know if one platform claims to cover all four.

The marketplace listing for Catalyst by Zoho makes that claim. It describes Catalyst by Zoho as "a full-stack development platform for building web applications, APIs, automation workflows, and AI-powered software." Those four kinds of product line up with his list: the web app is a web application, the partner interface is an API, the routines are automation workflows, and the AI feature is AI-powered software.

The description is the listing's own. The same page offers Catalyst by Zoho as a plugin, with an "Add to Claude" link.